# How to restore a Docker Compose MCP tunnel's `data/` directory from a backup

Use this procedure when a Claude Enterprise MCP tunnel is deployed with Docker Compose, all of its `data/` directory was lost, and you have a current backup of that directory. Run the commands in the install's deployment directory, which is the default location for Docker Compose repair commands.

First look at the tunnel's page in claude.ai. A **Beta** badge, a **Beta token**, or a missing **Connect tokens** section means that the tunnel is a research preview. These steps then apply only if it runs release 3.0.0 or later. For anything older, upgrade from research preview or contact your Anthropic account team.

## 1. Restore the directory

Put `data/` back from the backup with the same owner and mode that it had.

## 2. Update the server certificate

The server certificate in the backup can be expired. Go through these cases in order and use the first one that matches:

1. **You supply your own server certificate.** Copy in the current one, with the copy command used to set up the certificates.
2. **This is an added host**, one other than the first host. Copy the certificate from the first host.
3. **This is the first host.** Run the renewal command:

```bash
docker compose run --rm -T setup renew-cert --output=dir:/data --renew-before=720h
```

The order settles overlaps. A first host that uses your own server certificate matches case 1, so you copy the certificate and leave the renewal command alone. An added host with your own server certificate also stops at case 1.

## 3. Create the containers again

Create both containers again to finish the restore.